**I've used a few accounting integrations over the years, and my understanding is that the Campfire ERP integration for Claude has separate tools for the financial statements themselves, not only for things like vendors and transactions. Am I remembering that correctly?**

You are. Three of the tools on the Campfire listing in the Claude marketplace are named for financial statements: `balance_sheet`, `cash_flow_statement`, and `income_statement`. They appear among 12 tools in total. The other nine have names starting with `get_`, including the `get_vendors` and `get_transactions` tools you are probably thinking of. The statement tools are the three whose names lack that prefix.